Legal documents are often long and tedious to read, especially when they carry a lot of fine print and legal terminology. A developer who wants Claude to condense such text while keeping the key information can find several techniques collected in one place, from basic and multi-shot summarization through advanced methods and evaluation. That collection, with its emphasis on legal material, is the Claude Cookbook guide titled "Summarization with Claude", published August 7, 2024.